Before a capacity review at her publishing company, operations analyst Hana is asked to build a lookup table that turns the Claude API's limit names into readable column headings. She has no idea what those names look like and needs real examples to start from.

The names come from the `type` field of the `OrganizationRateLimitValue` object, defined in the Claude API's organization Rate Limits reference. That field is a string holding the limiter type, and Anthropic's documentation gives two examples:

```
requests_per_minute
input_tokens_per_minute_cache_aware
```

Each limiter type comes with a number in the object's `value` field, which is the configured limit value for that type. Hana copies both strings exactly into her table. Since `requests_per_minute` and `input_tokens_per_minute_cache_aware` are offered as examples, she also sets the table to display any unrecognized `type` string unchanged.